The Filevine API Connector is the integration described on the Filevine plugin page in the Claude marketplace. It gives Claude access to the Filevine API, and the means by which it does so is an MCP server. With that server between Claude and the API, users can interact with Filevine directly from Claude.